A badge reading **Needs certificate** still sits beside the connection's name, although the developer of an escape-room booking tool finished all his OpenSSL commands an hour ago. His instinct is to upload `data/tls.crt`, the certificate his proxy uses.

That is the wrong file. With MCP tunnels on Claude Platform (research preview), the proxy terminates inner TLS with a certificate signed by a certificate authority (CA) the developer controls, and the Claude Console is given the CA's certificate. In the quickstart, that file is `data/ca.crt`.

He opens the tunnel detail page, clicks **Add certificate**, and either uploads `data/ca.crt` or pastes its contents. The **Needs certificate** badge next to the tunnel's name then goes away. The server certificate `data/tls.crt` and its key `data/tls.key` are used by the proxy, which reads them from its mounted `/data` folder.